**Can the Claude migration skill set up retries for refused requests?**

*And does it do that for every model?*

It can, for a specific set of target models. `/claude-api migrate`, from the `claude-api` skill bundled with Claude Code, adds code that retries refused requests through one of three mechanisms: server-side fallback (typically `fallbacks: "default"`), the SDK middleware, or a fallback credit.

Fallback setup applies when you migrate to:

- Claude Fable 5.2, Claude Fable 5.1, or Claude Fable 5
- Claude Opus 5.6, Claude Opus 5.5, or Claude Opus 5
- Claude Sonnet 5.6 or Claude Sonnet 5.5

Claude Opus 4.8 and Claude Opus 4.7 are not on that list.